**Where is the training session from half an hour ago?**

Sam has just finished leading a Claude workshop for thirty caseworkers. Twenty minutes later he opens the **Breakdown** tab of the **Analytics** page in the Claude government organization admin portal, groups today's usage by **Member**, and finds that the attendees' workshop activity is missing. He wonders whether their accounts are broken.

The likelier explanation is timing. Figures on the **Breakdown** tab, which is in beta, run one to two hours behind, unlike those on the **Overview** tab. Activity from the past half hour simply may not be counted there yet.

Sam can look at **Overview** in the meantime and return to **Breakdown** after a couple of hours, when the delay has passed. He should also check his dates, because **First day** and **Last day** on **Breakdown** refer to UTC days, not his local ones.